Nearly half of new business, stated as a range of 40-50%, is the share that Anthropic's case study credits to features powered by Claude at one cloud cost management vendor. That estimate rests on what prospective customers prioritize when they evaluate the platform. The vendor is Pelanor, which sells an AI-powered FinOps platform that helps enterprises understand their cloud spending through conversation.